**Tabs and its contract tools in the Claude marketplace**

Tabs is a partner listed in the Claude marketplace on claude.com, where it appears under the tagline "Make complex revenue simple at scale." Its listing offers the Tabs MCP connector. MCP stands for Model Context Protocol, and through it the connector lets AI assistants like Claude query a user's billing, revenue and contract data held in Tabs.

The Tabs listing describes the working pattern simply: a user connects their AI tools to Tabs and then asks questions in natural language. Tabs says no custom integration code is required for this.

A connector exposes named tools, and eight of the Tabs tools concern contracts and the agreements around them. Five carry the `contracts_` prefix:

- `contracts_get`
- `contracts_list`
- `contracts_billing_term_groups_get`
- `contracts_performance_obligations_get`
- `contracts_usage_get`

The first two follow a get-and-list pairing seen across the connector. The other three have names that point to particular parts of a contract: its billing term groups, its performance obligations and its usage.

Three more tools sit next to these. Commitments have their own pair, `commitments_get` and `commitments_list`. Renewals have a single tool, `renewals_list`, with no matching get tool in the listing.

Contract data is one of the three kinds of data the Tabs listing names, alongside billing and revenue, and these eight tools are the part of the connector whose names address it most directly.